A logistics company runs its fleet-tracking backend on AWS. The platform team controls who can touch what through IAM, and finance wants software spending to arrive through AWS Marketplace. A developer adding Claude-written delivery summaries is told to fit both arrangements, yet the team would like Anthropic itself to be running the service they call.

Claude Platform on AWS matches that situation. It is access to the Claude Developer Platform that Anthropic operates and that is reached through AWS infrastructure. Three AWS mechanisms come with it. Requests are authenticated with SigV4, the AWS request-signing scheme. Access is controlled with AWS IAM (Identity and Access Management). Billing goes through AWS Marketplace. The logistics developer therefore signs calls with AWS credentials, the platform team governs access in IAM, and the charges are billed through Marketplace, while Anthropic remains the operator.